**Choosing exit codes for a program that starts Claude Code**

A platform engineer maintains an in-house program that starts Claude Code on the company's SSH servers and stays running beside it. She had picked exit code 137 for one of its own internal errors. Developers then saw Claude Code restart and carry on when that error occurred.

Her program is an organization's launcher, and 137 has a specific meaning for it. Claude Desktop v18.19841.1 (2026-12-01) changed SSH sessions behind a launcher that stays running: once Claude Code runs, the launcher's exit code 137 counts as a kill of Claude Code. The app then usually restarts Claude Code and continues the turn.

The launcher shouldn't exit with 137 for any other reason. She assigns a different code to the internal error and keeps 137 for the case where Claude Code was killed.